**Q: I'd like to give Claude Tag something bigger than one-off requests, but I'm not sure what kind of work suits that. Any suggestions?**

A: Pick something you keep healthy over time. Good candidates for an ongoing job in Claude Tag include a launch, a stream of decisions, or a resource that people depend on. Take a launch as the example. Claude watches the tracker and the channels, works out why something is stuck, finds what is missing, and brings you the decisions that only you can make. For that to work, Claude needs connections to what it has to read, along with a message from you stating the goal, what it owns and which decisions to check with you on.